**Q: My impression is that Factory's Droids are aimed at big engineering organizations rather than solo developers. Have I got that right?**

That matches how Anthropic's case study on Factory describes the business. Factory's customers are enterprises, and the company typically works with organizations that have hundreds to thousands of engineers. Droids, Factory's Claude-powered systems for automating labor-intensive tasks across the software development lifecycle, were built with large-scale development in mind. Factory CTO Eno Reyes traced the need to what happens as companies grow, when organizational structure and engineering practices become inconsistent and lead to bottlenecks and slowdowns.